A film-subtitling studio already runs its workloads on Google Cloud. Its assistant discusses a feature film line by line, and the lead developer needs long sessions summarized without discarding Claude's reasoning about the latest scenes. First he has to confirm that his platform and model qualify.

The feature is compaction with preserved thinking. It is in beta and uses the beta header `compact-2026-09-04`. Claude Models on Google Cloud (Google managed) offers it in beta, as do the Claude API, Amazon Bedrock, Claude Platform on AWS and Microsoft Foundry.

He can pick any of nine supported models:

- `claude-fable-5-2` and `claude-fable-5-1`
- `claude-mythos-5-2` and `claude-mythos-5-1`
- `claude-opus-5-6` and `claude-opus-5-5`
- `claude-sonnet-5-6` and `claude-sonnet-5-5`
- `claude-haiku-5-5`

Choosing a listed model doesn't make kept thinking valid by itself. The kept turns must also be sent unchanged right after the summarized messages, and `system` and `tools` must stay the same.